**Q: Brand name has an accent in it. QuickDesign search finds nothing. Missing, or a search problem?**

It could be either, so test a few spellings first. QuickDesign's v0.5.3 search fix made Spy Brands, its competitor ad library, handle diacritics and prefix or suffix wrapping. With the fix, `flufie`, `myflufie` and `https://myflufie.com` all match `Flufié`. However, the QuickDesign backend you're reaching, which the QuickDesign skill calls the BFF, might not have deployed v0.5.3 yet. For brand names with unusual characters, the skill tells Claude to try variants before declaring a real miss:

```bash
quickdesign spy brands --search "flufie"
quickdesign spy brands --search "flufié"
quickdesign spy brands --search "myflufie"
```

When all three return `[]`, the skill treats the brand as really not indexed.